**What hooks, MCP servers and CLIs do in a plugin**

A hook is the Claude Enterprise plugin component that acts automatically when an event occurs in a session; the moment before Claude uses a tool is one such event. An MCP server, named for the Model Context Protocol, connects Claude to tools and data held in another system. A CLI is a command-line program that Claude is allowed to run because the plugin includes it. A plugin, the package that the Plugins API manages, can carry these alongside skills, commands and agents.